An online course platform checks student discussion comments by sending many of them to the Claude API in one prompt. The reply lists violations, and instructors need to see the original wording. The developer's first idea is to have Claude quote each comment back and then search the list for matching text.

No text matching is needed. In batch moderation, each comment is tagged in the prompt as `<message id={idx}>`, where `idx` comes from Python's `enumerate`. Each violation in the JSON reply has an `id` that corresponds to the message's position in the batch, so it works as a list index. Here `user_comments` is the list that was sent and `response_obj` is the parsed reply:

```python
for violation in response_obj["violations"]:
    print(f"""Comment: {user_comments[violation["id"]]}
Violated Categories: {", ".join(violation["categories"])}
Explanation: {violation["explanation"]}
""")
```

The expression `user_comments[violation["id"]]` retrieves the student's comment as written.